**My callback mints a JWT for each individual user. A teammate suggests replying with `"reuse": "deployment"` everywhere. Is that safe?**

Not for your tokens. On a self-hosted Claude Managed Agents server with the `oauth_exchange` supplier, `reuse` says which sessions can use the gateway token. With `deployment`, sessions share it, so that value is only for a token that names your organization and no person. A shared per-user token would be usable by sessions other than the one it was requested for.

Reply with status `200` and this body:

```json
{ "assertion": "<signed JWT>", "reuse": "session" }
```

With `session`, which is the default, only the session in the request can use the token. That is the value suited to a token naming one user.